The offboarding code in a fitness-studio newsletter tool loops over every Claude link it has on record for a departing gym and ends them one by one. The author worries about a link missing from the table.

Claude Platform OAuth, which is in beta, can do this in one request. At `https://auth.claude.com/v1/oauth/revoke`, the `user_profile_id` parameter takes a `uprof_` ID, the user profile that represents the customer in the app's organization. It ends all of the app's connections on that profile. By contrast, `connection_id` takes an `ocon_` ID and ends only that one connection. For a gym that is leaving entirely, the tool sends `user_profile_id` with its client authentication parameters (`client_id`, `client_assertion_type`, `client_assertion`) and leaves out `connection_id` and `token`, because a request carries exactly one of the three.